Choosing a web tool on the Claude API starts with what the task requires. If Claude has to look across the web for information on a topic and cite the results, the match is the web search tool. Where the task instead centers on reading what is at a specific URL, the web fetch tool fits. A question such as "latest quantum computing breakthroughs" suits web search, whereas reading one known article address suits web fetch.